The Savri Claude Connector handles funnels in the Savri web analytics platform with four tools. Three of them list, create and delete funnels: `savri_list_funnels`, `savri_create_funnel` and `savri_delete_funnel`. The fourth, `savri_get_funnel_stats`, fetches funnel stats. Together they account for four of the 15 tools that the connector exposes to Claude.